**A development setup with no package manager step**

To start working on Anthropic's SaaS plugins for the @claude agent, a contributor does not configure any package manager. The bundled scripts need just `curl` and `jq` at runtime, and nothing else is a runtime dependency. Two shell commands complete the setup, one to clone and one to enter the folder:

```sh
git clone https://github.com/anthropics/claude-tag-plugins.git
cd claude-tag-plugins
```

This is the environment setup that CONTRIBUTING.md describes for the GitHub repository anthropics/claude-tag-plugins.